Noor, a consultant, has just set up Claude Cowork in the Claude desktop app and plans to test it with dummy files.

Real material is the better test, because Cowork is only as useful as the context it has. She points Claude at an actual project folder, or copies its contents into a new folder if she'd rather not use the live one yet. Next she connects one app, the one holding most of her work context. Then she asks for a summary:

```
Take a look at everything in this folder and write me a brief on what you've learned — what's in the folder, how the documents relate to one another, any surprising insights, or other information you think would be pertinent to share.
```

Finally, Noor checks the brief against her own knowledge: what Claude caught, what it missed or got wrong, and what surprised her.